**Finance asked me where the Claude charges would show up if we went through Azure, or through Google instead. What do I tell them?**

On Azure, the offering is Microsoft Foundry. It provides Claude through Azure-native endpoints, and the billing goes through the Azure Marketplace.

On Google's side, the offering is named Claude Models on Google Cloud, and it is billed through Google Cloud. Its operator is either Anthropic or Google, so don't describe it to finance as always being run by Google.

Both routes exist so that you can use Claude while keeping the cloud account and billing that your company already has. The short version for the spreadsheet is Azure Marketplace for Microsoft Foundry, and Google Cloud for Claude Models on Google Cloud.